Dana runs a two-person tutoring startup. Her cofounder pasted a Claude credential into a public forum post by mistake, and she wants it shut off with no possibility of anyone switching it on again.

The Revoke API Key endpoint in the Claude API's beta reference does this. It turns an API key off for good:

```
POST /v1/organizations/api_keys/{api_key_id}/revoke
```

Dana puts the exposed key's ID in place of `{api_key_id}`. She should confirm the ID first, because revoking can't be undone. Disabling works differently: a key turned off with `POST /v1/organizations/api_keys/{api_key_id}/disable` stays off only until it is enabled again through the `/enable` endpoint. Revoke is the permanent action and disable is the reversible one, so revoke matches what Dana wants.